# Practice problems: counting fetches against `max_uses`

Claude's web fetch tool in the Messages API accepts `max_uses`, a limit on fetches in a single turn. Unless stated otherwise, each problem assumes `claude-opus-5-6` with this definition:

```json
{"type": "web_fetch_20260318", "name": "web_fetch", "max_uses": 3}
```

**1. The model makes three direct fetches, and one of them fails. It then calls web fetch directly once more. What comes back?**

A `web_fetch_tool_result` that is an error with the code `max_uses_exceeded`. The failed attempt counted as one of the three.

**2. The first request makes two direct fetches and stops with `pause_turn`. The application resumes it. How many fetches remain?**

One. Resuming after `pause_turn` continues the same turn, so the earlier fetches still count.

**3. Does the answer change if the follow-up request instead ends in a message holding only `tool_result` blocks?**

It does not. Such a request also continues the turn.

**4. The earlier request's fetches came from code execution through dynamic filtering, in which the model runs code to filter content before it enters context. Do they carry over?**

They do not count against the limit in the continuing request.

**5. Filtering code calls web fetch more times than allowed. How does that surface?**

The code execution run ends with an error.

**6. The turn is resumed with a resumption token from Resumable Messages, a beta feature. Is the total held to three?**

No. The limit covers each request separately in that case, so the turn can exceed three calls.

**7. `max_uses` is removed from the definition. What limit takes its place?**

None, because the parameter has no default limit.